**Does turning the mode off lower effort or remove tools?**

Neither happens in Anthropic's Python orchestration mode example for the Claude API. With subagent fan-out disabled, the Workflow tool remains available on per-request opt-in, the bash tool (unsandboxed on the local machine) stays listed, and effort keeps the value of `EFFORT`, which is `"xhigh"`. Each orchestrator request also carries the same 64000-token output cap and the same timeout. The single call site behind this is `client.messages.stream(...)`, whose result is read through `stream.get_final_message()`.

```python
max_tokens=64000,
output_config={"effort": EFFORT},
tools=[WORKFLOW_TOOL, BASH_TOOL],
timeout=REQUEST_TIMEOUT_SECONDS,
```